**Hallucination test**

A hallucination test shows whether Claude or another AI assistant will confidently invent a source that sounds plausible but isn't real. Ask it to recommend two or three specific resources on a topic you know, such as a trade association, an industry publication, a regulatory body or a well-known supplier. Spot-check at least one of them. Confirm that the organization exists, that the website is right and that the contact information is accurate.